# Audit Checklist: Finding Beta Dependencies in a C# Claude Project

Before a release, a maintainer may want a list of every place where a project depends on beta parts of Anthropic's official C# SDK. Text searches over the solution produce most of it.

**1. Search for `Anthropic.Helpers.Beta`.** This namespace holds the beta helper utilities, including `BetaToolRunner`, which runs tool execution loops automatically. Every hit is a beta dependency.

**2. Search for `BetaTool`.** Apart from the runner, names of the form `BetaTool*` are the beta-endpoint tool types from `Anthropic.Models.Beta.Messages`. Record them as beta.

**3. Clear the non-beta tool code.** Tool use as such is supported through the Messages API. Files that use only the `Tool*` definition classes, `ToolUseBlock` and `ToolResultBlockParam` draw on `Anthropic.Models.Messages` and stay off the list.

**4. Search for context editing and compaction.** The config types for both features are beta-endpoint types in `Anthropic.Models.Beta.Messages`, and requests that carry them go through `client.Beta.Messages.*`. Useful search terms are `BetaContextManagementConfig`, `BetaClearToolUses20250919Edit` and `BetaCompact20260112Edit`.

**5. Ask about Managed Agents.** The C# SDK supports Managed Agents, and that support is in beta, so any use belongs in the report.

A finished report for a small project might read:

| File | Finding | Status |
|---|---|---|
| `WeatherTools.cs` | `ToolUseBlock`, `ToolResultBlockParam` | non-beta |
| `AgentLoop.cs` | `BetaToolRunner` | beta |
| `LongChat.cs` | `BetaContextManagementConfig` | beta |

One trap affects step 2. A search for `Tool` alone matches both families, so read the prefix and the file's `using` lines before classifying a hit.